`AUTHRET_*` codes 0 to 4 of the Zoom Windows Meeting SDK cover success, credentials and account status, as tabulated in the Zoom plugin's troubleshooting guide. `AUTHRET_SUCCESS` is 0. `AUTHRET_KEYORSECRETEMPTY` (1) reports an empty SDK key or secret, so the JWT token string should be verified as not empty. `AUTHRET_KEYORSECRETWRONG` (2) reports an incorrect key or secret, so app credentials should be checked for a match. `AUTHRET_ACCOUNTNOTSUPPORT` (3) means that the account does not support the SDK, and `AUTHRET_ACCOUNTNOTENABLESDK` (4) means that the SDK has to be enabled for the account.